Twenty-four hours is the window for completing one pass through local session pages in Anthropic's Compliance API, and exceeding it has two different effects. When listing local sessions, a stale token is accepted, yet sessions may be skipped because it is checked against the current retention boundary. When reading local session messages, tokens expire 24 hours after the first page of that pass; beyond the window, paging starts over with no token. The parameter that carries these tokens is `page`.